# Design note: keeping a way back during an MCP tunnel CA change

This note concerns Claude Enterprise MCP tunnels for which the operator supplied a certificate authority (CA) and its key. A change plan should state how to return to the old CA, and several platform behaviors limit that path.

**Helm's rollback isn't the path.** Issuing a server certificate from the new CA puts that certificate in service. Running `helm rollback` afterward does not undo it.

**The return window has two conditions.** The old CA must still be active and must have more than 90 days left. The setup component issues server certificates for 90 days and refuses any CA that expires earlier.

**The old material must survive.** On Helm, keep the old Secret and its name. On Docker Compose, this deployment command overwrites `data/own-ca/`:

```bash
sudo install -m 0400 -o 65532 -g 65532 /path/to/ca.crt /path/to/ca.key data/own-ca/ &&
  docker compose run --rm -T setup
```

Save the old `ca.crt` beside the old `ca.key` in the secrets manager before the first run only, and retain both until the old CA is revoked.

**Returning means running setup again.** On Helm, point `certificates.caSecret` at the old name, run setup, then repeat the certificate check and restart with the old `ca.crt`. On Docker Compose, repeat the issuing and checking steps with the old files, including the copy to each added host. Finish before anyone revokes the new CA, and leave the old one unrevoked. Then revoke the unused certificate and, on Helm, delete the new Secret.

**Revocation comes late.** A revoked CA makes requests fail immediately on every install that still uses it, until an Owner adds it again or it is replaced. When moving forward, an Owner revokes the entry with the old fingerprint under **Certificates** only after each install serves the new certificate and a tool-call test passes.